To confirm what a Claude workspace rate limit update stored, read the reply to the update itself, because a list request sent moments later may not show the change yet. The reply names only the surviving overrides on the group: cleared limiter types drop out, and clearing the last one leaves `limits` empty. It has the form of a single `data` item from the workspace list, with `type` set to `workspace_rate_limit`, and comes from `POST /v1/organizations/workspaces/{workspace_id}/rate_limits/{rate_limit_id}` in the Rate Limits API (Admin API, not on Claude Platform on AWS).